Verified is a developer tier shown on plugin listings in the Claude marketplace. The marketplace explains it in one line: "Verified plugins come from developers whose identity Anthropic has verified." What Anthropic has verified, by that wording, is the identity of the developer. Codetenet, a plugin made by Kasadara Technology Solutions and listed under Engineering and Code, is one example of a plugin with this tier.